**Caching the document but not the chunk**

Across requests for one document's chunks, the document text repeats while the chunk changes. Splitting a single user message into two text blocks lets only the repeating part carry `"cache_control": {"type": "ephemeral"}`, which turns on prompt caching for it:

```python
"content": [
    {
        "type": "text",
        "text": DOCUMENT_CONTEXT_PROMPT.format(doc_content=doc),
        "cache_control": {"type": "ephemeral"},
    },
    {
        "type": "text",
        "text": CHUNK_CONTEXT_PROMPT.format(chunk_content=chunk),
    },
],
```

Here `DOCUMENT_CONTEXT_PROMPT` wraps the document and `CHUNK_CONTEXT_PROMPT` presents the chunk with the instruction. The request goes through the Anthropic Python SDK's `client.messages.create` at `temperature=0.0` and `max_tokens=1024`. The Claude Cookbook's September 13, 2024 contextual retrieval guide packages it as `situate_context(doc, chunk)`.